**`output_behavior`**

`output_behavior` sets which memory store a dream writes its result to in the Claude API's beta Dreams feature, where a dream is an asynchronous job that reorganizes a memory store using past sessions. Its options are `create_new` and `update_existing`. When a create request leaves it out, it defaults to `create_new`.

```
BetaOutputBehavior = BetaOutputBehaviorCreateNew or BetaOutputBehaviorUpdateExisting
```